`CLAUDE_SUBAGENT_BG_SHELL_MAX_MS` was removed in Claude Code v2.1.260 and is now a no-op, so setting it changes nothing. Before its removal, the variable capped how long a background shell command started by a subagent could run. The value was expressed in milliseconds, and the default was 60 minutes.